To get a finished answer from Claude on Amazon Bedrock once tool results are ready, sending the results alone is not enough. The request must contain the whole history, which runs from the user's question through Claude's assistant message to the user message with the results, plus the same tool schemas used earlier. In the Python notebook of the Claude Academy Bedrock course, the `chat` helper receives the history as `messages` and the schema through `tools`, making up the final call:

```python
text, parts = chat(messages, tools=[get_current_datetime_schema])
```